# Migration Checklist: From a Single-Agent Client to a Multiagent One

A client written for one agent in Claude Managed Agents (beta) still creates one session and reads one stream after the agent becomes a coordinator that delegates to subagents. The SDK sets the `managed-agents-2026-04-01` beta header on `client.beta.sessions.*` calls, and multiagent needs no additional header. Each subagent runs in a thread, an event stream with its own history, and the client has several new things to handle.

- [ ] **Recognize five lifecycle events on the session stream:** `session.thread_created`, `session.thread_status_running`, `session.thread_status_idle`, `session.thread_status_rescheduled` and `session.thread_status_terminated`.
- [ ] **Key your state by thread.** Every one of those events supplies `session_thread_id` and `agent_name`. Use the id as the key and the name for display.
- [ ] **Separate recoverable errors from fatal ones.** Mark a thread active on `session.thread_status_running`. Show "retrying" on `session.thread_status_rescheduled`, which follows a retryable error. An unrecoverable error surfaces as `session.thread_status_terminated`, though that event has benign causes too, such as archiving.
- [ ] **Pass the stream's identity to message handlers.** A single delegated task shows up twice: as `agent.thread_message_sent` on the primary (session-level) stream and as `agent.thread_message_received` on the child's stream. A handler that equates `agent.thread_message_received` with "subagent finished" breaks as soon as it is attached to a child stream.
- [ ] **Drop single-model cost estimates.** Against the session's shared budget, each thread's usage is priced at the model that served it, which can differ from the coordinator's.
- [ ] **Review session-level budget logic.** When a thread is waiting on `requires_action`, that wait takes precedence over the budget cap at the session level.